**Q: I've written a handful of skills for Claude Code and people at work keep asking for them. What are my options for getting them to other people?**

Claude Code has three main routes for sharing skills. The first is committing them to a Git repository, so that everyone who clones the project receives them. The second is packaging them in a plugin and distributing that plugin through a marketplace, where other users can discover and install it across their own projects. The third is enterprise managed settings, which administrators use to deploy skills to the whole organization. Pick by audience: the repository suits one team's codebase, a plugin suits skills that help people beyond your team, and managed settings suit standards that must apply everywhere.